# Timeline: the overlap of two tunnel clients in a Docker Compose token switch (Claude Enterprise MCP tunnels)

A tunnel client reads its connect token when it starts. On Docker Compose, the switch to a new token starts a second client and removes the first only after the second has authenticated. The timeline below begins once the new token is stored in `data/connect-token`. Every command runs in the shell used for that step, in the deployment directory.

**One client.** The running container's ID is captured before anything changes:

```bash
OLD=$(docker compose ps -aq tunnel-client)
```

**Two clients.** Scaling adds a client that reads the new token, and its ID is whatever remains after `OLD` is filtered out. This overlap is the reason the tunnel must be below its tunnel client limit.

```bash
docker compose up -d --no-deps --no-recreate --scale tunnel-client=2 tunnel-client
NEW=$(docker compose ps -aq tunnel-client | grep -v "$OLD")
```

**The test.** After a five-second pause, the new client's logs decide whether the old container is stopped and removed:

```bash
sleep 5; docker logs "${NEW:?}" 2>&1 | grep "at capacity" ||
  { docker logs "$NEW" 2>&1 | grep "relay authenticated" && docker stop "$OLD" && docker rm "$OLD"; }
```

**Back to one client.** With `relay authenticated` in the output, the client that remains is the new one. An empty output gets one more run of the command. If that run is also empty, or if `at capacity` appears, the second client is the one to remove.

**Afterward.** Record when the new token expires, since a tunnel client disconnects soon after expiry. An Owner revokes the old token only when every other install has switched too, because revocation disconnects any install still using it.